# Worked example: budgeting compute for the binder gauntlet

The binder-gauntlet skill in Anthropic's anthropics/life-sciences repository tells Claude to budget compute explicitly. The method is to time one complex prediction per predictor and multiply.

**The base figure.** Check A1 re-predicts each binder–target complex with predictors outside the design objective. In the skill's own example, 30 designs × 2 predictors × 3 seeds comes to about 180 complex predictions. Monomer refolds and controls come on top of that number.

**Why controls belong in the budget.** Every validation protocol is first run on positive and negative controls through the same pipeline as the designs, and the controls' numbers are reported beside the designs'. In the skill's words, "A pipeline that cannot separate a known binder from a scrambled sequence is not evidence." The controls, check A3, are run early and then again through each protocol the first time it is used.

**The expensive tier.** Four checks are reserved for leads before the final pick: the full paralog/ortholog/decoy panel (A6), binding-dead mutants (A7), full-length-target refolds (A9) and any MD, meaning molecular dynamics (A10). Running A6–A9 on 10 leads roughly doubles the base figure.

**The cheap tier.** Part B, the developability profile of each design, takes CPU-minutes.

**Where the cost lands.** If GPU work is dispatched as Kubernetes or Slurm jobs rather than run in the session, all structure-prediction runs in Part A, the binding validation, are submitted as batch jobs, and the controls are included. The session keeps Part B, the superpositions and the write-up. Results are written to a working folder in the user's directory such as `gauntlet/<target>/`, one sub-folder per round, and never to the skill's folder.